**A customer asks whether they can disable their key now**

After a platform removes a customer-held key from a user profile, the end customer may want to disable it in Google Cloud. The platform should tell them to leave it working: data stored earlier still depends on it, and Anthropic continues to need it. Buckets are no different, and neither are resources that were replaced or turned off rather than removed. The obligation follows any such change made through the data controls API (beta) for Enterprise Frontier Safeguards, a beta offering on Claude Models on Google Cloud (Google managed).